# Design note: how loudly email-agent listeners speak

Listeners in the email-agent demo of Anthropic's claude-agent-sdk-demos repository are TypeScript scripts that respond to events and reach the user through `context.notify`, which accepts a priority of `"low"`, `"normal"` or `"high"`. Three example listeners use four levels of interruption between them.

**Silence for spam.** The `smart_classifier` listener asks Claude to categorize incoming mail. When the category is `"spam"`, it files the message away and stops before any notification:

```typescript
if (classification.category === "spam") {
  await context.archiveEmail(email.messageId);
  await context.addLabel(email.messageId, "spam");
  return;
}
```

**Low priority for housekeeping.** The `auto_archive_newsletters` listener calls `context.archiveEmail(email.messageId)` and `context.markAsRead(email.messageId)`, then reports the archive with `priority: "low"`. That report is optional, and removing it makes the archiving silent.

**A priority that depends on content.** The `daily_summary` listener sends one message containing the unread total plus a line for every non-empty category. It passes `priority: urgent.length > 0 ? "high" : "normal"`, where `urgent` is its list of urgent unread emails, so the summary is high priority only when such mail exists.

**High priority or nothing.** For non-spam mail, `smart_classifier` acts quietly first. It stars the email with `context.starEmail` if `suggestedAction` is `"star"`, and it applies any `suggestedLabels` one at a time with `context.addLabel`. It notifies only when Claude rated the priority `"high"`:

```typescript
if (classification.priority === "high") {
  await context.notify(
    `${classification.category.toUpperCase()}: ${email.subject}\n${classification.reasoning}`,
    { priority: "high" }
  );
}
```

An email classified as normal or low can therefore be starred and labeled without the user receiving a message about it.